**`"file_unchanged"` and TypeScript Agent SDK v0.3.317**

`"file_unchanged"` was a `type` value of `FileReadOutput`, the `Read` tool's result union, and TypeScript Agent SDK v0.3.317 removed it. Code that checks for the value stops compiling. The fix depends on the Claude Code version that produced the Read results. If they come only from v2.1.317 or later, delete the check. If any come from an earlier version, saved results included, declare the removed type yourself and cast the Read call's `tool_use_result`.

```typescript
import type { FileReadOutput } from "@anthropic-ai/claude-agent-sdk/sdk-tools";

// Stops compiling on Agent SDK v0.3.317
const isUnchanged = (out: FileReadOutput) => out.type === "file_unchanged";
```